**Q: My plant manager wants to hear "this works today." When will Claude for Manufacturing actually say that about a connection?**

Only when the run saw evidence. The plugin's `custom-connector` skill tells Claude never to write "works today", "available now" or "nothing needed from IT" otherwise. Evidence means a licence or permission the customer confirmed, an export or report they showed exists, or records shown back. Without it, Claude names each open condition: whether the licence includes API access, whether the integration user can be granted the scope, whether the deployment is reachable, and whether the export or report exists and who may schedule it. Every proposed field mapping stays "proposed, unverified" until instance evidence exists.